`latency_optimization/` is the folder in the cookbooks repo from which the Claude Cookbook's "Latency Optimization on the Claude API" notebook has to be started. The notebook reads three subfolders by relative path: `assets/` holds the mock data, `results/` holds the logged runs, and `desk_agent/` holds the tasks, simulated tools, and graders. The module `latency_stats.py` supplies statistics, tables, and charts. A `.env` file in this same directory carries the API key:

```
ANTHROPIC_API_KEY=your-anthropic-api-key
```